# Questions and answers: monitors and user settings in a Claude Code plugin

The answers refer to this `plugin.json` fragment:

```json
{
  "userConfig": {
    "retry_count": {
      "type": "number",
      "title": "Retries",
      "description": "How many times to retry a deployment",
      "default": 3,
      "min": 1,
      "max": 10
    }
  },
  "experimental": {
    "monitors": [
      {
        "name": "deploy-status",
        "command": "\"${CLAUDE_PLUGIN_ROOT}\"/scripts/poll-deploy.sh",
        "description": "Deployment status changes",
        "when": "on-skill-invoke:deploy"
      }
    ]
  }
}
```

**When does `deploy-status` begin running?** This monitor, a background shell command declared inline, starts the first time the `deploy` skill runs, as `"on-skill-invoke:deploy"` specifies.

**What changes if `when` is removed?** The default `"always"` applies, and Claude Code starts the monitor at session start and on plugin reload.

**How does a user set `retry_count`?** Claude Code prompts for `userConfig` values when the plugin is enabled, so no manual edit of `settings.json` is needed.

**Could the key be `3_retries`?** No. Keys consist of letters, digits and underscores, and a digit can't come first.

**What happens when the user enters nothing?** The `default` of `3` is used. A default may be a string, number, boolean or array of strings. Setting `required` to `true` makes the configuration dialog reject an empty value.

**What do `min` and `max` do?** They bound a `number` option, here between 1 and 10.

**Which optional fields shape a `string` option?** The `multiple` field allows an array of strings. The `options` field lists the accepted values as a picker in `/config`. It requires Claude Code v2.1.271 or later, and earlier versions can't load a plugin that declares it.

**Can the monitor's `command` include `${user_config.retry_count}`?** No. Monitor commands reject `${user_config.*}` references.